**My weather server from the MCP "Build an MCP server" tutorial says "Failed to retrieve grid point data". What's wrong?**

That error usually has one of three causes: the coordinates are outside the US, the National Weather Service (NWS) API is having issues, or your requests are being rate limited.

Each cause has a matching fix. Verify that the latitude and longitude are US coordinates, since this server relies on the US National Weather Service and handles only US locations. Add a small delay between requests to deal with rate limiting. To find out whether the problem is on the service's side, check the NWS API status page.